**Linked billing email schedule**

Customer emails in Linked billing (Claude Platform, beta) come from Anthropic on these occasions:

* Linking completes.
* The customer unlinks the app; the message doesn't name who did it.
* The app's back end ends the connection through the API.
* Spend reaches 80 percent of a cap, and again the cap itself, except when the cap is $0 USD.

Messages about linking and unlinking point to the customer's Linked platforms page. Some organizations receive none of these emails.